**Q: Some of our machines use Claude Desktop's built-in SSH client. If I allowlist the bastion, `ProxyJump` will work on them, yes?**

No. The built-in client refuses every `ProxyJump`, even when the jump host is listed in `sshHostAllowlist`, the list of hosts allowed for SSH remote sessions. That affects how you collect jump hosts from `ssh -G` output. You can skip `proxyjump` lines only on devices where the built-in client makes every connection, for example with `sshTransport` set to `builtin`. On all other devices, keep those lines in your search, because Claude Desktop 3.1623.0 or later checks jump hosts against the allowlist.